**Q: I wrote `foreach ($client->models->list() as $model)` with the Claude API PHP SDK, and `$model` isn't a model at all. What am I iterating over?**

You're iterating over pages. A list call in the PHP SDK returns a page object, and a `foreach` directly over that page yields pages, not the items inside them. To walk through every item, call `pagingEachItem()`, which fetches them all:

```php
foreach ($client->models->list()->pagingEachItem() as $model) {
    echo $model->id, "\n";
}
```

If the items on the page that you already hold are enough, call `getItems()` on it. That method returns the current page's items only.